**Q: Writing my imports by hand, no autocomplete. What are the packages for the vault and credential params in the Managed Agents Java SDK?**

There are two. In Claude Managed Agents, a vault stores MCP server credentials, and `VaultCreateParams` lives in `com.anthropic.models.beta.vaults`. The credential classes are one level deeper, in `com.anthropic.models.beta.vaults.credentials`: `CredentialCreateParams`, `CredentialUpdateParams` and the `BetaManagedAgentsMcpOAuth*` parameter classes.

```java
import com.anthropic.models.beta.vaults.VaultCreateParams;
import com.anthropic.models.beta.vaults.credentials.CredentialCreateParams;
import com.anthropic.models.beta.vaults.credentials.CredentialUpdateParams;
import com.anthropic.models.beta.vaults.credentials.BetaManagedAgentsMcpOAuthCreateParams;
import com.anthropic.models.beta.vaults.credentials.BetaManagedAgentsMcpOAuthRefreshParams;
import com.anthropic.models.beta.vaults.credentials.BetaManagedAgentsMcpOAuthUpdateParams;
import com.anthropic.models.beta.vaults.credentials.BetaManagedAgentsMcpOAuthRefreshUpdateParams;
```

The layout mirrors the beta client calls: `client.beta().vaults()` handles vaults, and `client.beta().vaults().credentials()` handles the credentials inside them.